**Postmortem: slow first replies after each deploy (Claude Messages API, Python, `claude-opus-5-6`)**

*What happened.* Our code-help service pre-warms the prompt cache, meaning it loads the system prompt into the cache before a user asks anything. First replies were still slow, and we found three faults.

*Fault 1: wrong order.* We started the warm-up in the background and accepted traffic at once. The warm-up belongs at startup or on a scheduled interval, and real user requests should go out only after it completes, when the system-prompt prefix is already cached.

*Fault 2: no repeat.* We warmed once per deploy. A pre-warmed entry expires like any other, so the default 5-minute cache needs a new pre-warm request at least every 5 minutes. When gaps between user requests are longer, the 1-hour cache duration is the right choice instead.

*Fault 3: a leftover `max_tokens: 1`.* Where the request allows it, `max_tokens: 0` is preferred. It leaves no single-token reply to throw away, bills no output tokens and makes the purpose of the call unambiguous.

*Fix.* One function now builds both calls, so `model` and `system` cannot drift apart. Only `max_tokens` (0 or 1024) and the user message differ.

```python
import anthropic

client = anthropic.Anthropic()

SYSTEM_PROMPT = [{
    "type": "text",
    "text": "You are an expert software engineer...",
    "cache_control": {"type": "ephemeral"},
}]

def call(text: str, max_tokens: int):
    return client.messages.create(
        model="claude-opus-5-6",
        max_tokens=max_tokens,
        system=SYSTEM_PROMPT,
        messages=[{"role": "user", "content": text}],
    )

call("warmup", 0)  # finishes before traffic opens
response = call("How do I implement a binary search tree?", 1024)
```

The warm-up is not free: it incurs a cache write charge when the prefix is not already cached.